**How to request the HIPAA configuration for local Claude Code and Claude Cowork**

These steps are for organizations on a HIPAA-ready Claude Enterprise plan that want Claude Code and Claude Cowork, running on members' own computers, covered under Anthropic's business associate agreement (BAA). The coverage is put in place through what Anthropic calls the HIPAA configuration.

1. **Confirm that you have an Anthropic account team.** Coverage is available on request to organizations that have one.

2. **Check the scope against the tools your members use.** The coverage includes Claude Code (local mode) and Cowork (local mode), on the conditions Anthropic sets out for it. Seven things are outside it: cloud sessions, IDE extensions, beta features, connectors, MCP servers, plugins, and skills.

3. **Settle the decision before applying anything.** The HIPAA configuration takes effect for the whole organization, so it is not a setting for one team or one member. The Primary Owner, the person who applies it, can't remove it afterward.

4. **Ask the account team to make the HIPAA configuration available.** This request comes first, because the Primary Owner's step follows it.

5. **Have the Primary Owner apply the configuration.** Anthropic assigns this final step to the organization's Primary Owner.

Steps 2 and 3 belong ahead of the request and the application because of those two properties: the configuration reaches everyone in the organization, and the Primary Owner has no way to take it off again.